**`1 comment not read` during a Claude Code watch**

A line such as `1 comment not read (no write access, or a bot that you haven't named)` tells you that Claude skipped a comment on your pull request. It appears during a watch, the ongoing work that Claude Code's `/ship` or `/steward` starts. Open the link in the message and read the comment yourself. If you agree with it, tell Claude what to change. To have Claude read a bot's comments, or those of a reviewer in a private bitbucket.org or Azure DevOps repository, add that review bot or reviewer.